**How does `ant` decide between text and base64 for an `@` file?**

*I reference both prompt files and PDFs with `@./path` in the Anthropic `ant` CLI. Can I control the encoding, or is it all guesswork?*

You can control it. By default, an `@file` reference (a string starting with `@` in a stdin body or structured flag value, which `ant` replaces with the named file's contents) base64-encodes binary files automatically, so a PDF referenced as `data: "@./scan.pdf"` needs no preparation on your side.

Two prefixes override the automatic choice. `@file://` forces the contents to be inlined as text, and `@data://` forces base64 encoding. Reach for them when the field needs a specific form and you want that stated in the command itself.